**Q: An invoice says "ACME SUPPLY #4412" and my vendor list has no exact match. Wouldn't it be harmless for Claude to add it as a new vendor?**

No. The ap-processor skill in Anthropic's Small Business plugin warns that creating a new vendor record for every branch number or formatting variant does damage in two ways. It splits the vendor history that makes future coding automatic, and it makes the AP aging report (the report of unpaid bills by age) wrong. Claude is told to fuzzy-match the name against existing vendors first, meaning to look for close rather than exact matches, and then propose the match to the owner. A new record is created only when the owner confirms that the vendor is genuinely new.